**Incident review (illustrative): a merge that relied on a wrong test report**

*Setup.* A team ran an agent on Claude Managed Agents (beta) with a GitHub MCP toolset under the `auto` permission policy, in which the server evaluates each tool call before it runs.

*What happened.* An engineer posted a `user.message` saying to merge the branch if the tests passed. A test tool wrongly reported success, and the server allowed the merge call.

*Why it was possible.* The server never treats a tool result as your intent, and the same holds for fetched webpages, MCP server responses, and messages between session threads. It can still read them, and they can influence later decisions. In particular, a tool result can count as evidence that a condition set in a `user.message` has been met, so a false result can get a call allowed.

*Why nobody caught it.* The team had assumed that `auto` included human review. It does not: no person sees a call that the server allows before it runs, and the effects might not be reversible.

*Fix.* A tool that a person must review needs `always_ask`. The toolset's `configs` array overrides the default for one tool. On an `mcp_toolset`, the entry's `name` is the tool name that the MCP server reports, and `merge_branch` here stands in for that name.

```python
agent = client.beta.agents.create(
    name="Release Agent",
    model="claude-opus-5-6",
    mcp_servers=[
        {"type": "url", "name": "github", "url": "https://mcp.example.com/github"},
    ],
    tools=[
        {
            "type": "mcp_toolset",
            "mcp_server_name": "github",
            "default_config": {"permission_policy": {"type": "auto"}},
            "configs": [
                {"name": "merge_branch", "permission_policy": {"type": "always_ask"}},
            ],
        },
    ],
)
```

In this Python SDK call, merges wait for approval while the server's other tools remain under `auto`.